Lucía, a QA analyst, asks Claude Code to run a long test suite and also to list the files in a log folder. Scrolling back through the session afterward, she notices that both entries show `This call was interrupted before it returned a result` where the output should be.

In Claude Code, that line means the call was cut off before it handed anything back, so there is no outcome to read. What to do next depends on whether the result still matters. If it does, the fix is to ask Claude to run the call again.

Lucía needs the test results for her report, so she tells Claude, "Run the test suite again." She has since looked at the log folder herself and no longer needs that listing, so she leaves the second call alone.